**Q: My C# MCP server talks over stdio. I added a few `Console.WriteLine("got request")` calls for debugging and now it's broken. A print statement can't do that, can it?**

It can, and in this setup it does. `Console.WriteLine()` and `Console.Write()` both send their text to standard output (stdout). In a Model Context Protocol (MCP) server that uses the STDIO transport, writing to stdout corrupts the JSON-RPC messages, and the server stops working. The rule for STDIO-based C# servers is strict: never call either method. Remove those debug lines and route your diagnostics through a logging library that writes to stderr or to files. The restriction is specific to STDIO; an HTTP-based MCP server can log to stdout without this problem.